# Code Review: Publishing MCP Inspector v2 Ports From Docker

A teammate proposed this command for running the MCP Inspector container, with `<inspector-image>` standing for the image name:

```bash
docker run -p 6274:6274 -p 127.0.0.1:6275:6275 -p 6278:6278 \
  -e MCP_INSPECTOR_API_TOKEN=my-pinned-token \
  <inspector-image>
```

**Comment 1: `-p 6274:6274` is a bare publish.** Without an address prefix, the port is reachable from every host interface, which means the whole network. Behind that port is the Node server that owns the MCP connections and can start stdio processes when asked, and its API token is the barrier between that power and whoever reaches the port.

**Comment 2: the pinned token does not make up for it.** The backend injects the token into the HTML served at `GET /` so that reloads and bookmarks continue to work. Whoever can load the page can read the token, and a custom `MCP_INSPECTOR_API_TOKEN` is disclosed in just the same way as a generated one.

**Comment 3: the prefix is inconsistent.** Ports `6275` and `6278` are the MCP Apps listeners. If you publish them, both need `127.0.0.1:`, and only one has it here.

**Author's question: "The image already binds everything, so does the prefix matter?"** It does. The image sets `DANGEROUSLY_BIND_ALL_INTERFACES=true` because the Inspector has to bind `0.0.0.0` inside the container to be reachable through `-p`. That setting applies to the container's interfaces. Host exposure is decided by the publish flag.

Approved version, reachable from this machine only:

```bash
docker run -p 127.0.0.1:6274:6274 \
  -p 127.0.0.1:6275:6275 \
  -p 127.0.0.1:6278:6278 \
  <inspector-image>
```